**Taint on the nodes, `scheduling` block in the RuntimeClass: aren't those redundant in a `runc` setup of self-hosted Claude Managed Agents? I'd like to drop one.**

Keep both, because they work in opposite directions. The taint `cma.anthropic.com/sandbox-node=true:NoSchedule` goes on each sandbox node and keeps other pods off it. The `scheduling` block belongs to the RuntimeClass, the Kubernetes object that picks the runtime and nodes for sandbox pods, and without it sandboxes can run beside your other workloads:

```yaml
scheduling:
  nodeSelector:
    cma.anthropic.com/sandbox-node: "true"
  tolerations:
    - key: cma.anthropic.com/sandbox-node
      operator: Equal
      value: "true"
      effect: NoSchedule
```

The separation matters because agents' commands under `runc` share the node's kernel, and a flaw there can give an agent control of every pod on the node.